**Briefing: the `contact-center/ios` skill in the Zoom plugin**

*Location.* The skill is the file `partner-built/zoom-plugin/skills/contact-center/ios/SKILL.md` in `anthropics/knowledge-work-plugins`, an Anthropic repository on GitHub. It belongs to the partner-built Zoom plugin for Claude.

*Purpose.* Its subject is the Zoom Contact Center SDK for iOS. The skill's description says to use it for native iOS chat, video, ZVA and scheduled callback integrations, for app lifecycle bridging, for the rejoin flow and for callback handling.

*Invocation.* The metadata block at the top of the file marks the skill as not user-invocable and lists six triggers:

```yaml
name: contact-center/ios
user-invocable: false
triggers:
  - "contact center ios"
  - "zcc ios"
  - "zoomccinterface ios"
  - "handleRejoinVideoOpenURL"
  - "zoomccservicedelegate"
  - "scheduled callback ios"
```

*Supporting material.* Four quick links lead to `concepts/sdk-lifecycle.md`, `examples/service-patterns.md`, `references/ios-reference-map.md` and `troubleshooting/common-issues.md`, in that order. A fifth file, `RUNBOOK.md`, holds a preflight and debugging checklist described as taking 5 minutes. The skill also gives two official documentation addresses, https://developers.zoom.us/docs/contact-center/ios/ and https://marketplacefront.zoom.us/sdk/contact/ios/index.html.

*Neighboring skills.* Under "Common Chains", its links to other skills in the same plugin, two entries appear. Contact Center apps in the Zoom client lead to the `zoom-apps-sdk` skill, and OAuth and identity lead to the `oauth` skill.